A photo-book service's assistant starts a slow layout job, tells the customer that it is underway, and calls no further tool. The program treats that as the end and exits, so nobody hears how the layout turned out.

With async tools on the Claude Messages API, where a slow call is answered as running and completed later, Claude ending its turn is normal and doesn't end the work. The loop stores the response, waits up to an idle limit for a call to finish, and sends the result in a new `user` message. It stops if none arrives. In Python:

```python
MAX_IDLE_SECONDS = 1800
if not calls:
    add_response(response.content)
    late_results = take_finished(MAX_IDLE_SECONDS)
    if not late_results:
        return
    add_results(late_results)
    continue
```

The application's own helpers store the response, wait for finished calls, and append results. Set the idle limit longer than the slowest tool takes.